Sentry CLI is a plugin listed in the Claude plugin marketplace on claude.com. It provides skills for using the Sentry CLI, where CLI stands for command-line interface, so that Sentry can be worked with from the command line. The listing sums the plugin up in one line: "Skills for using the Sentry CLI to interact with Sentry from the command line".